**Getting `docker` to work when Claude Code's Bash sandboxing is on**

When Claude's `docker` commands fail under Claude Code's Bash sandboxing, which limits where shell commands write and which hosts they reach, the solution is to run those commands unsandboxed. An unsandboxed command can reach the same files and hosts as you, so exempt only what the work requires: `docker compose *` is an example of a suitably limited pattern. Also ask Claude to omit `cd` from such commands, or they may stay in the sandbox anyway. The pattern belongs in the `sandbox.excludedCommands` list.